**Segment 1 in the QuickDesign voice-continuity workflow**

Segment 1 is the step that establishes "the voice" in the QuickDesign skill's workflow for multi-segment videos. It is an ordinary Seedance 2.0 R2V (reference-to-video) generation with native audio, meaning the model produces the speech itself. The script is written into the prompt as quoted speech, and the QuickDesign CLI's `--generate-audio` option is left on, which is its default. The later segments then match the voice that this first clip produced.